**If I set up the Microsoft 365 connector, does that also put Claude inside Excel and Word?**

No, those are two different products. The Microsoft 365 connector in Claude for Government works within Claude Desktop, where it lets Claude reach Outlook mail, calendar, OneDrive and SharePoint files, and Teams chats. The add-in for Excel, Word, and PowerPoint is called Claude for Microsoft 365, and it is a separate product with a setup process of its own.

Registering the connector's Microsoft Entra application and filling in the **Microsoft 365** card on the Config page sets up the Claude Desktop connector. To get the add-in, follow the Claude for Microsoft 365 setup.